**Decision guide: which financial Skills example to start from**

Claude has Excel, PowerPoint and PDF Skills, requested with the skill IDs `xlsx`, `pptx` and `pdf`. The Claude Cookbook notebook "Claude Skills for financial applications" (October 15, 2025) applies them to three use cases in Python with `claude-sonnet-5-5`, and the next notebook in the series goes further. Pick by what you need to deliver.

**You need to present a company's financial position.** Start with financial dashboard creation. It builds multi-sheet Excel models containing formulas and charts, generates executive PowerPoint presentations, and produces professional PDF reports.

**You need to analyze investments.** Use the portfolio analysis workflow. It covers portfolio analytics workbooks, presentations for an investment committee, and tools for risk metrics and rebalancing.

**You need several related documents from the same data.** Choose the automated reporting pipeline. It chains formats in a fixed order: an Excel analysis first, a PowerPoint summary second and PDF documentation last. The notebook offers this chain as a production-ready pattern for automating complex reporting workflows while optimizing token usage.

**You need something specific to your firm.** Move on to Notebook 3, "Custom Skills Development". That notebook is about building your own specialized financial skills, creating company-specific templates and implementing advanced automation.

The financial notebook assumes that you have completed Notebook 1, "Introduction to Skills". It also requires a configured Anthropic API key, Anthropic SDK 2.0.0 or later, and an activated virtual environment.